Five tools for working with meetings appear together on one Claude marketplace page. Going by their names, `search_meetings` concerns finding meetings, `get_meeting_transcript` and `get_meeting_summary` concern a meeting's transcript and summary, `get_meeting_participants` concerns its participants, and `get_action_items` concerns action items. The listing that names this set of five belongs to Fellow.ai, found at claude.com/marketplace/plugins/fellow-ai.